**Google Cloud, Anthropic managed: how do I list memory stores, and where does the workspace ID go?**

It goes in the URL path. On Google Cloud (Anthropic managed), the beta List Memory Stores request targets `claude.googleapis.com`, with your project, the `global` location and your workspace ID placed ahead of `/invoke/v1/memory_stores`:

```bash
curl https://claude.googleapis.com/v1/projects/$ANTHROPIC_GOOGLE_CLOUD_PROJECT/locations/global/workspaces/$ANTHROPIC_GOOGLE_CLOUD_WORKSPACE_ID/invoke/v1/memory_stores \
    -H 'anthropic-version: 2026-10-21' \
    -H 'anthropic-beta: agent-memory-2026-07-22' \
    -H "Authorization: Bearer $(gcloud auth application-default print-access-token)"
```

Authentication uses a bearer token produced by `gcloud auth application-default print-access-token`, which the shell substitutes into the `Authorization` header. Set `ANTHROPIC_GOOGLE_CLOUD_PROJECT` and `ANTHROPIC_GOOGLE_CLOUD_WORKSPACE_ID` first. The request also sends `anthropic-version: 2026-10-21` and `anthropic-beta: agent-memory-2026-07-22`.